A teaching assistant is preparing a workshop where some attendees bring Windows laptops, others bring Macs or Linux machines, and none of them has Conda. For this case the environment reference in the scvi-tools skill of Anthropic's Bio-Research plugin offers a pip-only install built on a Python virtual environment. Everyone creates the environment with the same command:

```bash
python -m venv scvi-env
```

Activation is the step that differs by operating system. On Linux or Mac it is:

```bash
source scvi-env/bin/activate
```

On Windows it is:

```bash
scvi-env\Scripts\activate
```

With the environment active, one command installs both packages:

```bash
pip install scvi-tools scanpy
```

The reference lists this as its second option. Its recommended option is a Conda environment, but the pip-only route needs no Conda at all.